**Q: For a daily stock check that turns up several low items, I believe StockPilot is meant to post just one message at the end. Right?**

That is right. Under the heading "Batch, don't spam", the notify-templates skill in the StockPilot workshop (anthropics/cwc-workshops) tells Claude to send one summary notification for sweeps and daily checks, not one per SKU (stock-keeping unit). Claude composes a single message listing the SKUs that were actioned, plus any that were deferred, and sends it once at the end. The skill's low-stock alert template is intended for a task about a single SKU. There is one exception: a task that explicitly asks for one alert per SKU gets the template filled once for each.